**Save refused because of a comment our org can't see. Can't an Owner just push it through?**

*My plan was to refresh, retry, and then hand it to our Owner.*

Skip that plan and contact your Anthropic account team. When the Security posture page in claude.ai says the attestation has a comment it no longer shows for your organization, reloading does not lift the refusal. The refusal can also apply to every member able to attest, Owners included, so a higher role may hit the same wall.

Retrying carries a real risk too. In some cases the page lets the save go through, and saving the attestation again can then delete the hidden comment without ever displaying it.